# Test plan for a memory handler's `view` command

These cases check a custom handler for Claude's memory tool, the client-side tool through which Claude reads and writes files under `/memories`. They apply in any SDK language and follow the recommended output formats; a team that deliberately returns other text should adjust the expected strings.

| Case | Input | Expected result |
|---|---|---|
| Empty store | `view` of `/memories` with no files | A normal result, not an error |
| Hidden file | Store holds `.draft` | Left out of the listing |
| Dependencies | Store holds `node_modules` | Left out of the listing |
| Depth | Nested folders | Listed up to 2 levels deep |
| Range | `"view_range": [5, 8]` | Lines 5 to 8 |
| Open range | `"view_range": [5, -1]` | Line 5 through the end of the file |
| No range | `view_range` omitted | Accepted, since the field is optional |
| Oversized file | More than 999,999 lines | `File {path} exceeds maximum line limit of 999,999 lines.` |

For the empty case, `BetaLocalFilesystemMemoryTool` in the Python and TypeScript SDKs is a useful reference: it creates the memory root ahead of Claude's first call and returns the listing header plus one size-and-path line for the directory.

Directory tests should match this shape, with readable sizes like `1.2M` and a tab before each path:

```text
Here're the files and directories up to 2 levels deep in {path}, excluding hidden items and node_modules:
{size}\t{path}
{size}\t{path}/{filename1}
```

File tests should compare whitespace exactly. Numbering starts at 1, each number is right-aligned in a field 6 characters wide and padded with spaces, and a tab comes before the content:

```text
Here's the content of /memories/todo.txt with line numbers:
     1	Draft the agenda
     2	Book the room
```

Range cases use text files, because `view_range` applies to text-file views.